**Moving the cache position in a conversation with preserved thinking**

As a conversation grows, an app may place its prompt caching marker at a different spot than before. On the Claude API, this leaves earlier thinking blocks valid for models with preserved thinking, such as Claude Sonnet 5.6. Those blocks are tested by the prefix check, which compares the system prompt, tools, and messages ahead of each block against what was recorded when it was produced. An indication of where to cache is nothing Claude reads as content, and so the check disregards it. The marker in question is `cache_control`.